**Can I see which Anthropic employee is behind an `anthropic_actor` entry? The email keeps coming back empty.**

No. In the Compliance API Activity Feed, `anthropic_actor` tells you that Anthropic acted on your organization, for example through internal tooling, and its `email_address` is `null` every time. Anthropic operators aren't represented by individual email; the field exists so the shape matches `user_actor`. A separate type, `system_actor`, covers automated background processing that Anthropic systems perform without a user or customer credential. That actor has a `service` field holding the name of the automated process when it is known, and the field is nullable.